**On Windows, how does Claude Code decide which git to run? Some of my PATH entries point at a network share, and I also change PATH in my settings.**

Claude Code 2.1.321 changed how it finds programs it starts itself on Windows, and git is one of them. The search now skips relative PATH entries, UNC PATH entries (network paths) and links onto a network share, so a copy of git reachable only through one of those is passed over. The same release also made the search pick up PATH changes from settings, so the PATH you set there is taken into account.